**I'd love a heads-up whenever a teammate publishes a new version of our agent. Does Claude Managed Agents have a push mechanism for that?**

Webhooks cover it. On June 30, 2026, webhooks for Claude Managed Agents were extended to three lifecycles: agents, deployments, and deployment runs. The supported event types were grouped as Agent events, Deployment events, and Deployment run events. A newly published agent version was one of the things you could react to, with no polling needed. The same release let you respond to a paused deployment or a failed scheduled run, so a single webhook-based approach can watch your teammate's version changes along with the deployments and runs.